**I'm new to the Mobbin plugin in the Claude marketplace, and I assumed it would make my screen look like some other company's app and drop my own design system. Is that how it works?**

No, the Mobbin listing describes something different. The plugin includes two things: the Mobbin MCP and a skill for redesigning your screen. That skill draws on patterns that real apps ship, but it does the redesign in your own design system. It also supplies the references behind every change, so each modification comes with the examples it was based on. In the listing's words, it is "a skill that redesigns your screen from patterns real apps ship, in your own design system, with the references behind every change."